**Code review: client swaps in a multi-language migration to Claude Models on Google Cloud (Google managed)**

*Change under review:* move our services from Claude Models on Google Cloud (Anthropic managed) to the Google-managed offering.

**Comment 1, Python client: approved.** The diff is correct, and the new client receives a project ID and a region.

```python
# before
from anthropic import AnthropicGoogleCloud
client = AnthropicGoogleCloud()

# after
from anthropic import AnthropicVertex
client = AnthropicVertex(project_id="MY_PROJECT_ID", region="global")
```

Our Messages API calls can stay as written, except for model IDs and unsupported features. The cURL smoke test can't be reused as it stands, since it needs its URL, headers, and body replaced.

**Comment 2, other SDKs.** Please confirm that each service follows this mapping:

| Language | Anthropic managed | Google managed |
| --- | --- | --- |
| C# | `AnthropicGoogleCloudClient` | `AnthropicVertexClient` |
| Go | `googlecloud.NewClient()` | `vertex.WithGoogleAuth()` |
| Java | `GoogleCloudBackend` | `VertexBackend` |
| PHP | `Anthropic\GoogleCloud\Client` | `Anthropic\Vertex\Client` |
| Ruby | `Anthropic::GoogleCloudClient` | `Anthropic::VertexClient` |
| Rust | `google_cloud::Client` | `vertex::Client` |

**Comment 3, model ID: change requested.** The config still says `claude-haiku-4-5-20251001`. Models earlier than Claude 4.6 separate the snapshot date with `@` on the Google-managed offering, so the value must be `claude-haiku-4-5@20251001`.

**Comment 4, `fallbacks`: change requested.** One service passes the `fallbacks` parameter. Server-side fallback isn't supported on the Google-managed offering, so rewrite that path with the client-side fallback pattern.

**Comment 5, image input: change requested.** The captioning service supplies images by URL. URL sources for images and documents aren't supported after the move, and the Files API is no substitute because it is also unsupported.